A developer who inherits a support bot's system prompt from the Claude Opus 4.8 or Claude Sonnet 4.6 era can sort suspect lines by symptom before running it on Claude Opus 5. In Anthropic's August 2026 test on 44 tickets, high spend traced to "verify twice" (a third cheaper per ticket without it) and "be maximally thorough" (nearly the same saving). Wrong answers traced to a hand-rolled scratchpad, rules that contradict each other, and a retired thinking setting, where each deletion won back 7 to 11 accuracy points. Removing such patterns is called a prompt audit.